At a large company with single sign-on, a platform engineer has logged in to the error tracker three times, and the automated fix still fails with authentication errors.

Another login won't help. The Sentry autofix quickstart (anthropics/claude-quickstarts) has an SSO limitation with three signs: credential validation says `invalid`, the first fix fails with `mcp_authentication_failed_error`, or 403s appear inside tool results. Any of these means the Sentry organization is rejecting the user-bound MCP OAuth token, through SSO enforcement or a similar policy.

The org-issued token that would work needs the header `Authorization: Sentry-Bearer`, and the Managed Agents vault can only send `Bearer`. For that reason the project's CLAUDE.md tells Claude not to loop on `npm run sentry-login` and to show the user "Known limitations" in the README.